**What command makes a new environment for custom workers?**

*Self-hosted Claude Managed Agents. Need an environment plus a key for my own workers. A colleague says to use the Claude Console. Right?*

Your colleague has the wrong tool. On a self-hosted server, you create both with the admin CLI, `cma-server-admin`, not in the Claude Console. The CLI sits at the top of the release archive, so change into that directory and pipe in the server API key:

```bash
echo "$ANTHROPIC_API_KEY" | ./cma-server-admin bootstrap \
  -base-url http://127.0.0.1:8400 -name my-env -key-file -
```

In this shell, `ANTHROPIC_API_KEY` holds the server API key, not a Claude API key. The address shown suits workers on the machine that runs the quickstart stack. Save the printed environment key right away, since it appears only once.